**Is there one allow-list rule that covers the Claude Science desktop app on macOS, whichever way it opens?**

Yes, a rule on the Apple Team ID `Q6L2SF6YDW`. On a Mac the app opens either in a browser tab or in its own window, and macOS treats these as two different apps, but that Team ID matches both. It also matches the app's helper programs, which are signed with identifiers such as `com.anthropic.claudescience.helper`. Note that the standalone desktop app has closed. Access ended on December 16, 2026 (January 8, 2027 for Enterprise), and Claude Science is now in Claude.